A circuit breaker that stays tripped in Inference hooks (Claude Enterprise) can come from an AI security server that ignores prompts because it was written for files alone (file checks are in beta). Recovery is probed with a prompt and nothing else, and without an answer the breaker remains tripped until **Enforce verdicts** is turned back on. The endpoint test, **Test connection**, likewise sends just a prompt. Each of them relies on **Prompt verdict timeout (ms)**, so that field remains editable even with **Check prompts and tool calls** off.